**Do I need to subtract a padding offset from Claude's coordinates?**

*I heard Claude pads images after resizing. I assumed that meant borders on all sides, so I was about to compute an offset. How big is it?*

There is no offset to compute. Claude adds padding only along the bottom and right edges of the resized image. The origin `(0, 0)` is the top-left corner, with x increasing rightward and y increasing downward, so padding never moves it.

A per-axis linear rescale is therefore enough: divide x by the resized width and multiply by the original width, then do the same for y with the heights. Use the resized dimensions from before padding as the divisor. Don't pad images yourself either, since Claude handles that step.